**Which branch should a pull request for anthropic-sdk-python target? Always `main`?**

Not always. PRs target the repository's default branch, which is `main` in the public repository. Elsewhere, CLAUDE.md says not to assume its name and to look it up instead:

```sh
gh repo view --json defaultBranchRef
```

An unreleased API feature is the exception. It has its own branch, and hand-written work for that feature targets the feature's branch instead of the default one. Those feature branches get force-pushed, so work on top of them is rebased with:

```sh
git rebase --onto <new-base> <old-base-sha>
```